Claude in Chrome puts Claude to work in the Chrome browser, next to the person using it. Claude can read what is on a website, click on the page, and navigate from one page to another. The user stays in control while this happens: by default, Claude in Chrome asks before sensitive actions, and each one can be approved or denied. On sites that require a login, the user must already be signed in.